Thinking-off settings on the Claude API come in two forms: one turns thinking off entirely, and the other turns off only up-front thinking, the reasoning a model does before it begins its reply. Support for them differs by Claude model. Some models accept such a setting at some effort levels, where effort is the parameter that sets how many tokens the model spends. Other models reject the setting. An application therefore confirms support for its particular model and effort level before it relies on either form.